**Q: I set the Claude Code variable that cuts nonessential traffic. Does it also cover the connection warm-up at launch, or is that separate?**

It is covered from version 2.1.290 onward. Claude Code 2.1.290, released October 5, 2026, changed `CLAUDE_CODE_DISABLE_NONESSENTIAL_TRAFFIC` to also skip the startup connection warm-up, on top of what the variable already did. If you already set it, the update extended its effect and you have nothing more to configure for the warm-up. To see whether your install includes the change, check the version:

```
claude --version
```